**`stateless_http=True` (MCP Python SDK)**

`stateless_http=True` enables stateless mode in the Python SDK for the Model Context Protocol (MCP). A server configured this way does not generate a session ID.

```python
stateless_http=True
```

The setting appears in SEP-2567 (created 2026-03-11), which removes protocol-level sessions from MCP, as an example of stateless support that existed in the official SDKs when the proposal was written. Its counterpart in the TypeScript SDK is `sessionIdGenerator: undefined`.